**A join that misses rows**

Lena maintains a game studio's internal dashboards. She matches Claude Code telemetry against her project list, which spells one repository `SpaceRacer`, and nothing matches. Some sessions show no repository at all.

Both symptoms follow from how Claude Code builds its `vcs.*` OpenTelemetry attributes, the repository labels enabled by `OTEL_METRICS_INCLUDE_REPOSITORY=true` on v2.1.269 or later. Values are lowercased, so the repository arrives as `spaceracer`, and Lena should lowercase her list before joining. Credentials, query strings, and fragments from the remote URL never appear in the values either, so she should not match on those parts.

The unlabeled sessions fall into three cases in which Claude Code omits the attributes: the session has no `origin` remote, the remote isn't URL-shaped, or the only enclosing repository is the user's home directory.